**Why deleting an Admin API key disappeared from the Rust SDK**

Rust code that deleted Admin API keys through Anthropic's SDK lost that endpoint on 2026-12-21, when it was removed from the library. On that same date, the Anthropic SDK for Rust gained support for Academy enrollments. Both the removal and the addition shipped in a single release, version 0.4.0.